Sofia brought a hobby project, a small recipe website, to Anthropic's Agent SDK workshop, and she wants her agent to work with its program files. Seeing other participants write JSON arrays for their agents, she begins wrapping each of her files in a JSON object so that it can sit in `02-breakouts/freeform/data`.

That conversion is unnecessary. In the workshop's freeform breakout, the `code` tool category does not use JSON files in the freeform data directory. Instead, `DATA_DIR` is pointed at an actual code directory.

This sets `code` apart from `knowledge`, `schedule`, `support` and `ops`, which are fed by JSON files such as `knowledge_base.json`, `calendar.json`, `tickets.json` and `services.json`. Sofia discards her wrappers, leaves the website's files as they are, enables the `code` category, and points `DATA_DIR` at the project's folder.